**Is passing a file by name the same as letting `ant apply` find it?**

*My script lists every changed file as an argument, `CONTRIBUTING.md` and CI YAML included.*

The two differ, and your script will hit the difference. `ant apply` (`ant` CLI) identifies a file's kind by a top-level `type` field, its directory (such as `agents/`) or a name starting with the kind. During a directory walk like `ant apply .`, files that match none of these, such as READMEs and CI configuration, are skipped.

Naming such a file on the command line removes the skip. An unmatched Markdown file is treated as an agent, so `CONTRIBUTING.md` would be applied as one. An unmatched YAML or JSON file, like your CI config, is an error. Pass the project directory instead of the list.